**A sales dashboard that outgrew its card**

Marek tried to fit a regional sales dashboard, with six charts and a comparison table, into a small box in the Claude chat. The labels became unreadable and he kept cutting charts.

His dashboard is an MCP App, an interactive interface that appears within Claude's conversation. The small box is an inline card, which is meant for at most 4-5 data points. Full screen mode fits better, because it gives complex interactions an immersive interface. It suits data visualizations and dashboards, detailed analysis tools, document editing, content that benefits from focused attention, and rich tasks that need more space than inline allows.

Marek can keep the card as a brief summary and give it a fullscreen button. A click on that button opens Claude's side panel first where there is one, and users go on to full screen from the panel.